A nightly cleanup job written by Daniel, a backend developer at a travel startup, sometimes crashes halfway and starts over. To avoid retiring the same bot identity twice, he keeps a text file listing the identities that the job has already handled. He also worries that a repeat call would overwrite the date of retirement.

The file is unnecessary for that purpose. In the Claude API's beta organization endpoints, Archive Service Account (`POST /v1/organizations/service_accounts/{service_account_id}/archive`) is idempotent, which means that repeating the call leaves the same result. A service account is a named non-human identity in the organization, and archiving one that is already archived returns the service account with its original `archived_at` timestamp.

Daniel's job can therefore resend the request after a crash, and the first archival time stays intact. Each call needs an OAuth access token with the `org:admin` scope, as Admin API keys are not accepted.